**The `@Claude` Slack app and its two versions**

The `@Claude` Slack app has two versions: the earlier Claude in Slack, labeled Legacy, and Claude Tag, labeled New. They are not separate apps. Claude Tag replaces the earlier version in place, so an organization that migrates has nothing to uninstall, and its existing Slack app and `@Claude` handle stay. No data migrates either. What changes is who Claude acts as and who sets it up: the earlier version answered through each user's own linked claude.ai account, while Claude Tag has one identity for the team, provisioned by an admin.